For a year-end briefing, a program administrator wants one chart of how much staff used Claude across twelve months, plus the matching audit trail. The agency spent the first part of the year on the browser version and then moved to Claude Desktop. Her numbers show nothing from the browser period.

The missing months are expected. Administrators cannot download audit events or usage figures from Claude for Government Web, the retired web app. Neither the Claude for Government Compliance API nor the **Analytics** page in the admin portal includes activity in the web app, so repeating the query in either place won't bring that period back. Her chart should state that web app use isn't covered. Should a records request or legal hold ever cover the web app, the agency takes it to its Anthropic representative.